The setup component of a Claude Enterprise MCP tunnel stack has no way to detect a wrong tunnel domain. For that reason, the engineer asks an Owner of the organization to check two values, the tunnel ID and the domain, against the tunnel's page in claude.ai. They are found in `values.yaml` for a Helm deployment and in `.env` for Docker Compose.